Indirect changes are edits to the content that the Claude API's preserved-thinking check compares, made without any line of harness code rewriting it. Three examples are a URL whose bytes change, an MCP tool list that isn't pinned, and a proxy. Each can alter earlier turns, the system prompt or the tool list between requests. On models with preserved thinking, such as Claude Fable 5.2, they count like explicit edits when deciding whether a harness needs migration.